`code_execution_20250825` is the right pick in the Claude API when Bash commands and file operations cover the job, because it behaves the same way on every supported model. In the Python SDK, the `tools` argument is:

```python
tools=[{"type": "code_execution_20250825", "name": "code_execution"}]
```

Move up to `code_execution_20260120` or later for REPL state persistence or programmatic tool calling (sandboxed code calling the request's other tools), neither of which Claude Haiku 4.5 has. The newer versions are also required as the code execution version for `web_search_20260209`, `web_fetch_20260209` and later.